Riders of a bike-share app got a station-closure notification five minutes after the developer froze the agent that drafts them. The notification function lives in the app's own backend, which was left running.

On a self-hosted Claude Managed Agents server, that function is a custom tool, and your application can start a custom tool call even when the agent's status is `paused`. Calls already sent can finish too. Pausing the agent is therefore half the job: stop the application as well, then check the notification system's records.

Other tool activity can also continue after a pause. MCP tool listings can retry, and web searches and fetches can run without appearing in the session history. An empty stretch of history doesn't show that the agent's tools were quiet, so the developer checks each tool's own records for that period.